Sixty seconds is the default time that a provisioning script has to return when a Claude Code self-hosted environment (public beta, Team and Enterprise plans) starts a runner on demand. The script is expected to hand the workload to your platform and exit, leaving the runner to boot on its own afterward. The orchestrator, the process that polls Anthropic for spawn requests, calls the script one time per request at `${hooks-dir}/spawn-runner`. The option that sets the time limit on this `spawn-runner` hook is `--hook-timeout`.